# Code review: a chat screen before release

This review covers a Swift chat feature built on Claude for Foundation Models, the beta package that exposes Claude through Apple's Foundation Models framework on the OS 27 betas.

```swift
let model = ClaudeLanguageModel(name: .sonnet5, auth: .apiKey("YOUR_API_KEY"))
let session = LanguageModelSession(model: model, tools: [FindRestaurantsTool()])

var shown = ""
let stream = session.streamResponse(to: "Suggest a place for dinner.")
for try await partial in stream {
  shown += partial.content
}
```

**The credential blocks release.** `.apiKey` takes a Developer API key scoped to one workspace and is meant for development alone. Once the app ships, the key can be extracted by anyone, and their requests are charged to your account. Replace it with `.appAttest` or `.proxied` first.

**The streaming loop repeats text.** `streamResponse(to:)` yields cumulative snapshots: each element holds the whole response so far, not just the newly added piece. Appending with `+=` duplicates earlier text, so assign instead:

```swift
for try await partial in stream {
  shown = partial.content
}
```

**The tool setup is correct.** A client-side tool is a type conforming to the framework's `Tool` protocol. It goes in the session's `tools:` array, exactly as with Apple's on-device model, and the framework executes it on the device when Claude calls it.

**Authentication failures are unhandled.** A failed authentication is thrown as `ClaudeError.missingCredential`. If the release build adopts App Attest, which verifies that the installation is a genuine build of the registered app, the failure arrives as `ClaudeError.attestationFailed` instead. The catch logic should match the mode that ships.